**Same tool setup in Claude Managed Agents?**

*Quick check: whatever I learned about tools in the Claude Messages API applies unchanged to Claude Managed Agents, right?*

Don't count on that. Claude Managed Agents arrives with a built-in toolset of its own, and Claude draws on it autonomously while working inside a session. Custom tools are possible too, but Managed Agents has a separate way of adding them. Before wiring anything up, open the Tools page for Claude Managed Agents. It covers both what the built-in toolset contains and the Managed Agents method for adding tools that you define yourself.